A horoscope-style newsletter tool lets editors type a "wildness" number from 0 to 10 and passes it unchanged to Claude. At 0 or 1 the calls succeed, but at 4 they come back as errors. The tool uses Claude API version `2023-06-01`.

The number lands in `temperature`, which on that version must be within 0.0-1.0. An invalid value gets a 400 `invalid_request_error`. Dividing the editor's number by ten, so that 4 becomes `0.4`, puts it in range.

Two limits apply to this fix. On API version `2026-10-21`, any `temperature` is a 400 for every model. Also, Claude Opus 5.6, Claude Sonnet 5.6, Claude Opus 5.5, Claude Opus 5, Fable 5/5.1/5.2 and Opus 4.8/4.7 have removed the parameter and return 400 when it is sent (Claude Sonnet 5.6 can accept a default value before `2026-10-21`). In those cases, delete it.